Ingrid maintains the internal tools for an architecture studio. She pushed a fix to one of the studio's Claude plugins, but colleagues report that their copies haven't changed. Their `main.log` files contain "couldn't check its repository".

This message comes from Claude Desktop on 3P and concerns a git plugin marketplace, the repository holding the `marketplace.json` catalog, when the entry has no pin. It means the git host returned no clear answer about whether the repository is private. While the message applies, Claude Desktop performs no automatic installs and no automatic updates from that marketplace.

Nothing gets removed from anyone's device: the plugins that people already have stay in place. Users also remain able to install and update plugins themselves, so Ingrid can ask her colleagues to update the plugin by hand while she investigates how the host responds.